**Worked example: reviewing a tool against the single-agent-loop-kit checklist**

Suppose a team submits a new tool for review, and the organization follows the `CONTRIBUTING-skills.md` template from anthropics/single-agent-loop-kit. In this illustration, the tool mirrors one API call, changes a record, and returns a summary rather than the underlying data. Its limit on when the change is allowed appears only in the text of a related skill. A reviewer on the central agent team checks it against the template.

**Scope.** The checklist says a tool does one thing a user wants, not one thing an API offers. A tool shaped around the API call fails this item and should be reshaped around the user's goal.

**Output.** Tools return raw data. The summary does not meet this item.

**Preconditions.** These must be checked inside the tool, and the failure message must tell the agent what to do next. A check that fails with no next step is not enough.

**The limit.** The template's skill checklist says hard limits are enforced in tools, not only written in the skill. The limit has to be enforced in the tool as well.

**Approval.** Because the tool changes something, it must be marked so that it goes through approval.

**Description.** It must say when to use the tool and must not overlap with another tool's description, so the reviewer compares it with the existing ones.

The tool's owner under the template is the team that owns the API behind it.